**Owner and mode for `data/tls.crt` and `data/tls.key` on a newly added host**

`data/tls.crt` and `data/tls.key` are the two TLS files that an added Docker Compose host of a Claude Enterprise MCP tunnel takes from the first host, the one set up earliest. Once they are in place, set their owner to `65532` and their mode to `0600`, and delete any copy made for the transfer. `docker-compose.yaml` and the `config/` directory are copied from the first host too.